Data handling terms for Claude's web search tool name one applicable endpoint: `/v1/messages` when the request includes a `web_search` tool. The tool's status there is eligible for zero data retention (ZDR), subject to restrictions for Covered Models, and eligible for HIPAA. An exception covers `web_search_20260209` and later versions, which use dynamic filtering (code that Claude runs to filter results). By default they are not eligible for Legacy ZDR, EFS ZDR or HIPAA readiness. Setting `"allowed_callers": ["direct"]` on the tool turns dynamic filtering off.